A prompt cache entry on the Claude API is not readable the moment a request is sent. It becomes available only once the first response begins streaming. If N requests with identical prefixes are launched in parallel, each one is still writing while the others look for an entry, so none can read what the rest are producing. All N requests pay full price even though their prefixes match byte for byte.